Anthropic's guidance for choosing an agent workflow pattern begins with the simplest pattern that solves the problem, and the default is sequential, where tasks run in a fixed order. A move to parallel, where independent tasks run simultaneously, is warranted when latency is the bottleneck and the tasks are independent. Evaluator-optimizer loops, which refine an output iteratively, should be added only when the quality improvement can be measured.